Finishing `claude auth login` through single sign-on (SSO) takes more egress than the regular sign-in hosts, and the machine that needs it is the one running the browser. Operators of Claude Code self-hosted environments, a Team and Enterprise public beta, should check the identity provider's SSO settings for Claude. If the Assertion Consumer Service (ACS) URL or redirect URI there is on `auth.workos.com`, that domain has to be reachable. For any SSO login, the browser's machine needs `sso.claude.com` and `api.workos.com`.